The `?` prefix on a PHP 8 type marks a property as nullable, and the Claude PHP SDK reads it as "optional" when generating a JSON schema for structured outputs. Properties without it are required.

```php
use Anthropic\Lib\Concerns\StructuredOutputModelTrait;
use Anthropic\Lib\Contracts\StructuredOutputModel;

class Event implements StructuredOutputModel
{
    use StructuredOutputModelTrait;

    public string $title;
    public ?string $venue;
}
```

In the schema for `Event`, `title` is a required field and `venue` is an optional one.